**Which products are most exposed to stale details from Claude Sonnet 5.5?**

Research tools and support assistants are the most exposed, since their value rests on details being current. Consider a support bot asked what a plan costs or whether an action is permitted. In chat and knowledge work of this kind, Claude Sonnet 5.5 at times skips a web search that would have revealed a change in what is charged, allowed or required. The reply then comes from the model's training knowledge, which can be out of date.